**Q: I've got a linter and a test suite already. Is it worth telling Claude Code the commands, or should I leave it to work them out?**

Tell it. Delba de Oliveira's July 22, 2026 article on verification loops in Claude Code calls it good practice to list your exact build and test commands in CLAUDE.md, so Claude doesn't have to infer them. This belongs to what the article calls toolchain verification: Claude aims to catch and act on error codes and warnings from any tool you provide, such as a linter. With the precise commands written in CLAUDE.md, Claude doesn't need to work out how your project is built and tested.